**Q: Our team is forever exporting spreadsheets from RainFocus to answer simple questions during a show. My understanding is that the Claude connector reads the event directly, so we could skip that. Correct?**

Yes, according to the RainFocus connector's listing in the Claude marketplace. It says that Claude works "all live from your event, without CSV exports or manual API wiring." The lookups covered by that claim are finding attendees and speakers, querying session schedules and room assignments, checking session and room capacity, monitoring on-site check-in status, and reviewing exhibitor and booth records. Access depends on having a RainFocus account with Integration Suite access and a configured MCP Profile, which is RainFocus's OAuth-secured connection layer for AI agents.